Step 6 of the prospect-intake skill in Anthropic's Claude for Financial Advisors plugin is an optional email step. If email is connected, Claude is told to offer to send the prospect the compliance-reviewed What-to-Expect Memo, the note explaining what happens after intake. Claude drafts the message and shows the advisor the full draft, subject and body, and sends only after explicit approval. It is never to send automatically and never to send the pre-compliance draft. If email isn't connected, or the advisor would rather send it personally, Claude hands back `what-to-expect-compliance-redraft.md`.